**New to the Anthropic Python SDK. `messages.create` gives me everything at the end. How do I get that typewriter effect in my terminal script?**

Swap `messages.create` for `client.messages.stream`, open it in a `with` block, and loop over `stream.text_stream`, which yields the text piece by piece as it arrives:

```python
import anthropic

client = anthropic.Anthropic()

with client.messages.stream(
    model="claude-opus-5-6",
    max_tokens=1024,
    messages=[{"role": "user", "content": "Hello"}],
) as stream:
    for text in stream.text_stream:
        print(text, end="", flush=True)
```

This example calls Claude Opus 5.6. In the `print` call, `end=""` stops Python from adding a newline after each piece, and `flush=True` sends each piece to the screen right away.